A seed company's developer is about to write code that merges two report rows, because the breeding team's Claude project was upgraded and now has two IDs: the classic `claude_proj_` one and a new `chan_` one. If the upgrade copied the classic project's tags, a report by project tag already does the merging. Claude Platform's usage and cost reports (beta, header `analytics-usage-cost-2026-08-24`) then put usage from both IDs under the same tag value:

```
group_by[]=tags.claude_project[crop]
```

With `crop` set to `barley` and copied during the upgrade, the `barley` row covers both IDs. This holds only until a tag changes on one of them. It also depends on the copy having happened: without it, usage under the `chan_` ID has no tag value for the time before a tag is set on that ID.